`morning-plant-pulse`, a skill in the Claude for Manufacturing plugin, ties its reference files to the steps of its overnight run. Step 1 loads `../data-consolidate/SKILL.md` for the join and the eight mismatch classes, when the engine cannot run. Step 2 loads `../daily-production-report/SKILL.md` for OEE (overall equipment effectiveness), the rankings and the reschedule scope boundary. Step 3 loads three files: `../../shared/live-dashboard.md` for finding, creating and updating the dashboard, `../../shared/contracts/pulse-day-record.md` for every field of the day record and the gap rule, and `reference/operations-dashboard.md` for the Today and Trend panels.